LinkedIn Ads Skills by PaidSync.ai, listed in the Claude marketplace, is made up of one connector and six skills. The connector is named Paidsync and connects to `mcp.paidsync.ai`. The skills are `linkedin-account-audit`, `linkedin-campaign-build`, `linkedin-conversion-tracking-check`, `linkedin-lead-gen-forms`, `linkedin-results-recap` and `linkedin-wasted-spend`, all of them concerned with LinkedIn advertising work.